Mei's old reporting program still runs on her laptop, and she would like to feed it and its replacement identical data and keep both sets of results.

When the legacy code can run locally, the `modernize-transform` command of the code-modernization plugin has Claude do this in addition to the tests. It runs both systems on the same inputs and saves each output in one of two folders, then lists the pairs in a cases file:

```
analysis/$system/equivalence/legacy/
analysis/$system/equivalence/new/
analysis/$system/equivalence/cases.json
```

Here `$system` is the name of the system given to the command. Paths inside `cases.json` are relative to that `equivalence` folder, and the file's schema is given at the top of `scripts/compare.py`, the script that then decides whether each pair is the same or different. The step applies only where the old code can run.